**Can I control what the server does to my image before the model sees it? If I pass an empty object, does that switch everything off?**

You can configure it, but an empty object does not disable anything. In the beta Claude Messages API (`POST /v1/messages`), an image content block has an optional `transformations` field that configures the transformations the server applies before the model observes the image. Each key names a condition for which the server transforms images, and its value selects the transformation applied. Any key you omit keeps its default behavior. That is why this is equivalent to leaving the field out entirely:

```json
{"transformations": {}}
```

To change a behavior, set the key for that condition.